**Inner TLS in an MCP tunnel**

Inner TLS is the TLS handshake that takes place inside the WebSocket stream reaching the MCP tunnel proxy. In the Docker Compose deployment of MCP tunnels on Claude Platform (research preview), the proxy listens on `:8080` over plain WebSocket, and the handshake within that stream uses the proxy's certificates. Anthropic verifies the handshake against the CA certificate registered for the tunnel in the Claude Console. The proxy config names the listener and the certificate files:

```yaml
listen_addr: ":8080"
tls:
  cert_file: /data/tls.crt
  key_file: /data/tls.key
```